A beekeeping-supply cooperative has a chat helper running on Claude Managed Agents, and its developer keeps pasting the co-op's hive-inspection checklist into every prompt. She would rather store the checklist once and have the agent carry it.

A custom skill, a package of agent instructions written in a `SKILL.md` file, fits this, and the work spans two APIs. The Skills API under `/v1/skills` manages the skill and its versions: `POST /v1/skills` creates the skill, and `POST /v1/skills/{id}/versions` adds a version. Attaching is a separate step on the agent definition. The `skills` array of `agents.create()` takes an entry of type `"custom"` with the skill's Skills API ID, as in this Python SDK call:

```python
agent = client.beta.agents.create(
    name="Hive Helper",
    model="claude-opus-5-6",
    system="You help members inspect their hives.",
    skills=[
        {"type": "custom", "skill_id": "skill_abc123", "version": "latest"},
    ]
)
```

The `version` field is optional and defaults to `"latest"`.